One session may need a different system prompt, model or tool set than its agent defines. Claude Managed Agents supports this at session creation, with the change limited to that single session. The values normally come from the persistent agent object (`Model`, `System` and `Tools` in the Anthropic Go SDK), which must exist before the session starts. To replace them for one session, supply the session's `agent` field in the form named `agent_with_overrides`.